An invoice emailed to a customer is the only thing that leaves the user's bookkeeping account when Claude works on it, and that email goes out when an invoice is sent. Money stays put as well, since payments, billing and bank connections live solely in the app. SuperBooks makes these claims for the SuperBooks connector in its Claude marketplace listing, which says the connector "never moves money".